Fatima is designing a note-taking panel for support agents at an appliance repair company. An agent may start notes on one customer, move to a second conversation and come back. Her first draft keeps the notes in a single variable, and she asks herself where each customer's draft should really be kept.

Two hard guardrails in the `contact-center/web` skill address this. The skill belongs to the partner-built Zoom plugin for Claude in Anthropic's knowledge-work-plugins repository and covers the Zoom Contact Center SDK for Web. It says to persist state by `engagementId`, the identifier of an engagement, and to expect context switching and background app behavior. Applied to Fatima's panel, each draft is stored under the `engagementId` it belongs to, and the design assumes that the context will change and the app may be in the background. The skill links an example file on the subject, `examples/app-context-and-state.md`.